**`MCP server "<name>" is disabled` and `MCP server "<name>" has stopped`**

Claude Code has two separate messages for an MCP (Model Context Protocol) server that is not currently active, and each carries its own fix.

- `MCP server "<name>" is disabled — re-enable it via /mcp to use its tools`: run the `/mcp` command and re-enable the server, after which its tools are usable again.
- `MCP server "<name>" has stopped. Call one of its tools or reconnect it.`: either call one of that server's tools or reconnect the server.